Claude Cowork conversations can draw more heavily on a user's usage as they grow. To stay caught up, Claude reads the whole conversation again with every new message, so a long chat may use more of the limit. Anthropic's July 16, 2026 guide to Claude Fable 5 in Claude Cowork recommends beginning new tasks in a fresh conversation. It adds that scheduled tasks count toward the limit too, and suggests checking them occasionally and turning off any that are no longer needed.